Three thousand app-store reviews went to Claude in a single bulk job for draft replies, and the mobile developer now has to attach each reply to the right review row and spot the ones that produced nothing.

With the Message Batches API in the Anthropic Python SDK, the outcomes are read by looping over `client.messages.batches.results(message_batch.id)`. Two fields do the sorting. `result.custom_id` repeats the label that the original request was given, so using the review's database key as that label makes the match direct. `result.result.type` reports the outcome as one of four values: `"succeeded"`, `"errored"`, `"canceled"` or `"expired"`.

```python
outcomes = {}
for result in client.messages.batches.results(message_batch.id):
    outcomes[result.custom_id] = result.result.type
```

Only rows marked `"succeeded"` have a reply to store, at `result.result.message`. The results can be read for 29 days after the batch was created.